A fund-level summary followed by a one-pager section for each portfolio company in the fund is the shape of the consolidated quarterly review pack that the Chronograph GP plugin for Claude can build. The pack covers one fund and is generated from Chronograph data. The plugin component that produces it is `chronograph-fund-quarterly-review-pack`.